A site reliability engineer named Ruben estimated that his MCP tool descriptions filled about 7% of the context window in Claude Code. He wanted that space for long log files, yet the descriptions were still loaded upfront.

The reason lay in MCP tool search auto mode, enabled by default in Claude Code 2.1.7 (January 14, 2026). It deferred tool descriptions, to be discovered through the MCPSearch tool, once they exceeded 10% of the context window, and Ruben was below that line.

Claude Code 2.1.9 (January 16, 2026) added the `auto:N` syntax for configuring this auto-enable threshold. N is the context window percentage, from 0 to 100. Ruben chose a value under his estimated 7%:

```text
auto:5
```

A colleague who wanted a threshold above 10% could pick a larger number, such as `auto:20`.